**Worked example: dividing "Claude with Amazon Bedrock" between two developers**

Two colleagues, Priya and Tomás, pick reading priorities from the Claude Academy course "Claude with Amazon Bedrock". Priya writes prompts and wants to measure how well they work. Tomás wants to learn the Model Context Protocol (MCP) and see Claude Code in use.

**Priya's selection.** She follows the course order, in which Prompt evaluations comes before Prompt engineering. In Prompt evaluations she studies a typical eval workflow, where "eval" is short for evaluation, and then generating test datasets and running the eval. Two approaches to grading end the module: model based and code based. Prompt engineering then gives her four techniques, each with its own lesson: being clear and direct, being specific, structuring prompts with XML tags and providing examples.

**Tomás's selection.** He begins with the Model Context Protocol module, which takes him through MCP clients, project setup, defining tools with MCP and the server inspector. From there it covers implementing a client, defining and accessing resources, defining prompts and using prompts in the client. Agents is the next module in the outline, and it returns to MCP in the lesson on enhancements with MCP servers. Tomás also finds Claude Code in action, parallelizing Claude Code and automated debugging there. The module's last three lessons are Computer Use, how Computer Use works and qualities of agents.

**A question they settle.** Priya asks whether the MCP lessons on prompts are part of her reading. They are not in Prompt engineering: "Defining prompts" and "Prompts in the client" belong to the Model Context Protocol module on Tomás's list.